The Rivet Event-Driven API Orchestrator guide, part of the partner-built Zoom plugin for Claude, describes a Node.js backend built with Rivet and names three situations that call for it. The first is a single service that needs event-driven workflows as well as API calls. The second is a wish to reduce custom OAuth and webhook boilerplate. The third is a project that composes multiple Zoom surfaces, which the guide lists as Team Chat, Meetings, Users, Phone and the Video SDK API.